Sixty minutes is the stated time after which files are deleted, and it covers both the original files and their searchable versions. Alongside that limit comes a statement that the files are never used for training. Both claims appear in the Claude marketplace listing for GetSearchablePDF, a connector that adds a text layer to scanned PDFs and to PNG and JPEG images so that their text can be searched.